When a file-reading tool is given a path that does not exist, the agent loop around Claude Fable 5.1 reports the failure to the model and does not skip the call. The Python client writes a short message that names the path, ties it to the original call with `block.id`, and flags it as an error. On the Claude API, that reply is an ordinary `tool_result` block with one added field:

```python
{
    "type": "tool_result",
    "tool_use_id": block.id,
    "content": f"File not found: {path}",
    "is_error": True,
}
```